`ANTHROPIC_BASE_URL`, when set in your shell to a gateway, was forwarded again to a woken background session in Claude Code v2.1.211. This applied when you woke a stopped session by attaching or replying from the directory it runs in, and under the same conditions as a fresh dispatch. As a result, a session authenticated through a gateway `ANTHROPIC_AUTH_TOKEN` resumed on the gateway instead of reporting `Not logged in`.